**What the Claude Tag Bundle rules and limits apply to**

The Claude Tag Bundle rules and limits constrain what you can put into a Bundle, which gives Claude tools in the Slack channels and workspaces it's attached to. They cover which plugins you can add, entry rules, and limits. For plugin additions, this means a request isn't accepted simply because it's well formed: the API refuses to add a plugin that doesn't meet the conditions for adding plugins. The Claude Tag API itself is a beta for Claude Enterprise organizations only.